> My understanding: flip Claude Tag to off-by-default and Claude disappears from exactly the unapproved channels, nothing more, nothing less. True?

It reaches further in some places and falls short in another. Making Claude Tag off by default in Slack, the procedure used with the Claude Tag API (beta, Claude Enterprise organizations only), turns Claude off in channels that are in use, so enable your approved channels beforehand. Group direct messages lose Claude too. An approved channel that is shared across a Slack Enterprise Grid might also go off.

One-to-one direct messages aren't covered at all. For those, or for a Grid's shared channels, see [Limit Claude Tag to specific channels](https://claude.com/docs/claude-tag/admins/restrict-access#limit-claude-tag-to-specific-channels) in the Claude Tag documentation.